**Q: I figured the merchant agent in the commerce-agents ticketing demo could pause a ticket tier like any other listing. Can it?**

It can't. In anthropics/commerce-agents, `MockTicketingMerchant` in `api/mock_merchant.py` raises `ChangeNotApplicable` when asked to pause a tier. That class is the entertainment example's `MerchantBackend`, the backend behind the merchant portal, and it runs over the same ticketing engine as the storefront. It adapts other merchant ideas to tickets as well. Stock means the open count for a tier. A restock releases held seats, and it does so through `add_capacity`. When a price moves, the fee lines stay fixed rather than changing with it.